A topologist sees that a worker has just returned a full proof, and the next round has far fewer questions than before. That is by design in `/math-proof:siege` (math-proof plugin). Once a complete written proof or refutation of the [GOAL] claim is in hand, the wave, meaning the round's batch of queries, shrinks to the verify queries the audit rule requires plus at most 2 others. Those others serve the final proof document: a corollary's full write-up, the proof of a lemma that was only cited, or an independent second proof. The exception is a step in which the judge sub-agent raises the goal to a more significant statement. Then the wave does not shrink. The verify queries for the proved chain still go out, and the rest of the wave, up to the cap, is composed for the new OPEN [GOAL] line.